Now and then, a coding helper for hobby weather stations gives no answer to a perfectly ordinary question about sensor firmware. The logged Claude Fable 5.1 response shows `stop_reason: "refusal"`.

That value is what a request returns when the model's safety classifiers block it, and on harmless coding work it can be a false positive. The developer should check the failing requests for three situations that make this more likely with Claude Fable 5.1:

* **Compile-check phrasing.** "Does this program compile without errors?" is better worded as "Are there any bugs in this program?"
* **Lesser-known programming languages.** Context about the language, such as access to its documentation, helps.
* **Base64 in tool output.** Tools that return base64-encoded data into the context can trigger a block, and removing them is the recommended fix.